An employee's SSN, date of birth, home address, and bank or card number must stay out of three places during payroll preparation: the run sheet, the chat, and any rendered page. The instruction matters because these details arrive in the data that Gusto and QuickBooks Payroll return. Claude's job is to read past them without repeating them. This rule is one of the prohibitions in payroll-prep, the payroll skill that Anthropic ships in its small-business plugin.